A publisher's fact-tagging tool runs on the Claude API, and the editor's rule for any speedup is that the tags must be as good as they are now. The developer has five faster variants and needs a way to decide which survive.

This is the "no drop" quality limit in latency optimization. Every change that fits gets tested, and only those scoring at least as well as the current setup on the project's eval are kept. An eval is the project's own test of output quality. The comparison allows for normal run-to-run noise, so a score that wobbles within that noise isn't treated as a drop. If the publisher has no eval, quality can't be checked at all: the variants remain proposals, and their timings carry the label "quality not checked".